The **Claude's connectors** tab is where an admin confirms that a new Claude Tag connector saved. A connector gives Claude its own credential for a tool, such as a Datadog API key, so it can act in that tool from Slack channels. Once saved, the connector appears on this tab under either **Services** or **Custom hosts**. Connectors are managed in **Organization settings > Claude Tag** under **Claude's access**, and adding one requires the **Owner** role or the **Claude Tag Admin** permission.